Aiko wrote a 95-character summary line for the Claude Code slash command her game studio uses, and the example checker complained about its length. She wants to know whether the command just failed.

It didn't. In `validate-frontmatter.sh`, an example from the command-development skill's `testing-strategies.md` (plugin-dev plugin, Anthropic's claude-plugins-official repository), an overlong `description` field in the YAML frontmatter produces a warning rather than an error, and the script carries on:

```bash
LENGTH=${#DESC}
if [ "$LENGTH" -gt 80 ]; then
  echo "WARNING: Description length $LENGTH (recommend < 60 chars)"
else
  echo "✓ Description length acceptable: $LENGTH chars"
fi
```

Two different numbers are involved. The warning appears only above 80 characters, while its text recommends staying under 60. A description around 70 characters is reported as acceptable even though it exceeds the recommendation. To follow the advice in the message, Aiko trims hers below 60.